**Q: PubMed plugin, Claude marketplace: which categories?**

Six of them. The Claude marketplace lists the PubMed plugin under Data, Research, Health and life sciences, Medicine, Papers and articles, and Reference docs.

Two of these name a subject area: Health and life sciences, and Medicine. The other four (Data, Research, Papers and articles, and Reference docs) relate to the kind of material or work involved. The mix matches the plugin's description in the marketplace, which reads "PubMed MCP server for searching biomedical literature and research articles." The same listing gives the plugin the Verified developer tier and shows one included connector, PubMed.